A scientist preparing for a study meeting needs to see which pathology images she has, check the details recorded for one of them, and look at a particular part of it. She asks which of Claude's tools deal with images directly.

In the Concentriq LS plugin for Claude, five tools cover this ground:

```
list_images
get_image_metadata
get_image_region
get_associated_image
get_viewer_urls
```

Their names refer to a list of images, an image's metadata, a region of an image, an associated image and viewer URLs. The first three correspond to the steps she has in mind. The plugin's Claude marketplace listing names viewing images among the things Claude can do once connected to Concentriq LS, and it states that Claude only works with images the user already has access to.